No server setup is needed when Claude builds an app through one plugin in the Claude marketplace, that plugin's listing claims. The stated reason is that a database, user sign-in, file storage, email and push notifications arrive with each project. The plugin making this claim is Floot, which builds and hosts websites and mobile apps using the user's own Claude subscription.